**"Usage limit reached · wrapping up" in Claude Code**

*Saw this message, but Claude Code kept going. Bug? Free usage?*

Neither. It's the wrap-up allowance. If you reach your five-hour session limit while Claude Code is partway through a response, it may continue briefly to finish the step it's on instead of halting mid-step, and it displays "Usage limit reached · wrapping up" while doing so.

The allowance is small and capped, and it isn't free, because that usage counts toward your weekly limit. It covers only a response already in progress, so a new message sent after you hit the limit doesn't qualify. On Pro it applies at most once per weekly usage period. The feature is rolling out gradually, and some accounts may not have it yet.